The owner of a small advertising shop spends every month gathering client numbers by hand from scattered spreadsheets. She wonders how another agency gives its staff and clients one place to bring data together.

Power Digital, a marketing agency profiled by Anthropic on September 23, 2026, builds its own platform for this, called Nova. It serves both Power Digital's teams and its clients. Clients connect their data through Nova, and Nova runs on Snowflake, a service companies use to store and analyze data. From there the platform powers three things: reporting, in-house tools, and models that improve marketing performance. The arrangement she can study is one in which client data enters through the agency's own platform, sits on Snowflake underneath, and feeds the agency's reports, tools and models.